After you fix a refused collector address, the Claude for M365 add-in for Excel, PowerPoint, Word, or Outlook picks up the new `otlp_endpoint` at a time that depends on where it was set. If the add-in's next load is the moment of change, that describes the Claude admin console. If the change arrives at the next load or at the add-in's next scheduled call, made before the current response expires, the OpenTelemetry address comes from a bootstrap endpoint response.